# How to Build a Scheduled Zoom Meeting Request

These steps follow the scheduled-meeting example in the rest-api skill of the Zoom plugin, a partner-built Claude plugin in anthropics/knowledge-work-plugins.

1. Set `type` to `2`, the value for a meeting with a fixed date and time.
2. Describe the meeting with `topic` and `agenda`.
3. Place it in time with `start_time`, written like `2025-03-15T10:00:00Z`, along with `duration` and a `timezone` such as `America/New_York`.
4. Add a nested `settings` object and match each value's type to the example. `host_video`, `participant_video`, `join_before_host`, `waiting_room` and `mute_upon_entry` take true or false. `approval_type` takes a number. `auto_recording` is given the string `"cloud"`, and `alternative_hosts` is given an email address as a string.
5. Send the body with `POST https://api.zoom.us/v2/users/me/meetings`.

The finished body in the skill's example looks like this:

```json
{
  "topic": "Q1 Planning Meeting",
  "type": 2,
  "start_time": "2025-03-15T10:00:00Z",
  "duration": 60,
  "timezone": "America/New_York",
  "agenda": "Discuss Q1 goals and milestones",
  "settings": {
    "host_video": true,
    "participant_video": false,
    "join_before_host": false,
    "waiting_room": true,
    "mute_upon_entry": true,
    "approval_type": 2,
    "auto_recording": "cloud",
    "alternative_hosts": "alt.host@example.com"
  }
}
```

Changing a setting later does not mean resending all of this. The skill states that an update through `PATCH https://api.zoom.us/v2/meetings/{meetingId}` needs only the fields to change, so a body can consist of a `settings` object holding just `waiting_room` and `mute_upon_entry`, or of `topic` alone.